A workspace admin at a company with a dozen engineering teams has some instructions he wants @Claude to have for oncall work everywhere. Chasing each team to add them separately would take weeks.

The `claude-tag-oncall` plugin, in Anthropic's `anthropics/claude-tag-plugins` repository, can be customized in two ways. The first works team by team: the `oncall-init` setup skill offers to import standing instructions from a team's own runbook doc or repo. The second fits his case. An admin can ship standing instructions alongside the plugin through admin-controlled configuration that delivers the plugin and its standing instructions together.

Because both travel in one delivery, the instructions arrive with the plugin itself and need no per-team setup. He puts them in that configuration, and no team has to run an import to receive them.